An industry analyst drafting a forecast wants to know where SK Telecom (SKT) intended to take its customer service AI after deploying Claude in Amazon Bedrock. Eric Davis, Head of AI Tech Collaboration Group at SKT, stated the plan in Anthropic's case study: "We're going to build a way more multilingual, way deeper model." The analyst should record this as a plan Davis announced, not a finished product. The case study also says automation will increase from the levels at the time because of workforce shifts. Alongside that, it says SKT remains committed to using technology to enhance the personal connections that distinguish exceptional customer service, not to replace them. By partnering with Anthropic, SKT aims to create a blueprint for companies worldwide that want to use AI while preserving the human elements of customer care.